A garden-center chain's internal tool began as a table showing the company's Claude add-ons. Version two adds "Upload" and "Remove" buttons, and the developer wonders whether the existing credential is enough.

In the Plugins API, available to Claude Enterprise organizations only, permissions come from the scopes on the Enterprise Admin API key. `GET` endpoints accept `read:plugins`, while `POST` and `DELETE` endpoints accept `write:plugins`. One key can carry either scope or both.

| Tool action | Request | Scope |
| --- | --- | --- |
| Show the table | `GET /v1/organizations/plugins` | `read:plugins` |
| Upload | `POST /v1/organizations/plugins` | `write:plugins` |
| Remove | `DELETE /v1/organizations/plugins/{plugin_id}` | `write:plugins` |

If the current key holds only `read:plugins`, the new buttons need `write:plugins`, so a key with both scopes serves the whole tool. The primary owner creates such keys. Some endpoints also accept other scopes, and two other scopes allow reads.